**Getting your own Claude plugin to coworkers**

Someone who has built or uploaded a plugin in Claude and wants colleagues to use it should first decide who controls access. If the author wants to pick the recipients personally, the plugin can go straight to named people in the organization through **Share**. If an Owner of the organization should determine who finds and installs it, the author sends it to the organization's library with **Publish to org**. This choice is available to members on a Team or Enterprise plan.